# Before and After Claude Code 2.1.251: Cloud Providers, Disabled Telemetry and Third-Party Models

Several changes in Claude Code 2.1.251 concerned sessions that run through a cloud provider, have telemetry turned off, or use a model other than Claude. Each change has its own scope.

| Feature | Applies to | Earlier behavior | Behavior in 2.1.251 |
|---|---|---|---|
| Footer PR badge | Bedrock, Vertex, Foundry, and telemetry off | Used `gh pr view` | Calls the GitHub API directly |
| Claude in Chrome browser actions | All sessions, including telemetry disabled | Telemetry-disabled sessions used the Chrome extension's own prompts | Always go through Claude Code's permission checks |

The PR badge, which sits in the prompt footer, makes its direct GitHub API call by way of `gh auth token`, `GH_TOKEN`, or `GITHUB_TOKEN`.

The `/radio` command has a slightly wider provider list than the badge. It became available on Bedrock, Vertex AI, Foundry, and Claude Platform on AWS, and also when telemetry is disabled.

Retries improved for the case in which the model produces a malformed tool call. Claude Code drops the broken output from the retry context, and this holds on Bedrock, Vertex, and Foundry as well.

The last change depends on the model instead of the provider. If the active model is not a recognized Claude model, as with third-party models behind a custom `ANTHROPIC_BASE_URL`, the default commit trailer reads `Co-Authored-By: Claude Code`.